**Q: I'm getting meeting error code 5 from the Zoom Meeting SDK on Windows. That's the wrong-password error, isn't it?**

No. In the Zoom plugin's Windows Meeting SDK troubleshooting guide, the wrong-password error is code 4, `MEETING_FAIL_PASSWORD_ERR`, and its solution is to verify the password. Code 5 is `MEETING_FAIL_SESSION_ERR`, which means an invalid meeting session, and the guide's fix for it is to verify the meeting number. Code 8, `MEETING_FAIL_MEETING_NOT_EXIST`, means an invalid meeting number and has the same fix. With code 5 or code 8, then, look at the meeting number that your app passes when joining, and turn to the password only when you see code 4.